Proofing a contract and collecting its issues is served by three tools in a Claude marketplace plugin for legal teams. At the level of a section the tool is `get_proof_issues_in_this_section`, at the level of a document it is `get_proof_summary_for_document`, and the third is `get_issues_list`. They are supplied by Definely, whose listing presents its MCP server as a way to catch broken links and inconsistencies.